**Running a self-hosted server that doesn't serve the console**

Out of the box, a self-hosted Claude Managed Agents server serves the console along with its other work. A team that wants a server without it changes one value from `true` to `false`. That value has two names: `CMA_CONSOLE__SERVE` as an environment variable, and `console.serve` as a key in the YAML settings file. Leaving both untouched keeps the console on.